**I use direnv, and my environment is supposed to follow the directory I'm in. Does Claude Code have hook events for reacting to that kind of change?**

Two hook events were added for this in Claude Code 2.1.83, released March 25, 2026: `CwdChanged` and `FileChanged`. As the names indicate, one concerns a change of the current working directory and the other concerns a change to a file. The release introduced them for reactive environment management and gave direnv as its example, which matches your setup. Check your install with `claude --version`, since both events first appeared in 2.1.83.